Halfway through a long travel-booking job, Olu's MCP server discovers that it needs the traveler to pick a seat. The server has already answered the original call with a handle, so Olu is unsure how to get the question to the user.

The Model Context Protocol (MCP) Tasks Extension proposal SEP-2663 (created 2026-04-27, status Final) handles this through the task itself. A task is the asynchronous handle returned from `tools/call`, which the client polls with `tasks/get`. When the server reaches a point where it needs an elicitation, meaning a request for information from the user, it sets the task status to `"input_required"`. On the client's next `tasks/get`, the server sends the elicitation payload in the `inputRequests` field of the response. The client later supplies the traveler's answer with `tasks/update`.

Olu should confirm details against the current MCP specification, since SEP-2663 preserves only the design as it was accepted.